`high` effort gives Claude Fable 5.2 better scores than `medium` on most of the coding and knowledge-work evaluations Anthropic tracks, at the price of more tokens and noticeably longer turns. Effort is the setting behind thinking, tool calls, turn time, and token use. The trade is suited to hard coding, research, agentic work, and long unattended runs. For interactive coding, chat, and everyday knowledge work, `medium` is the level that fits.